# Reading the credentials of a Claude Tag Bundle

In Claude Tag, a Bundle holds credentials, and sessions use the Bundle. The endpoints that manage those credentials belong to Anthropic's beta organization API and share one base path, `/v1/organizations/claude_tag/bundles/{bundle_id}/credentials`. Five operations are available there: list, create, get, update and delete. Two of the five read what a Bundle holds.

The first is List Bundle Credentials:

```
GET /v1/organizations/claude_tag/bundles/{bundle_id}/credentials
```

It returns the credentials that the Bundle holds. The order is set by the `created_at` field, with the newest credential first.

The second is Get Bundle Credential, which adds a credential's identifier to the path and returns that one credential:

```
GET /v1/organizations/claude_tag/bundles/{bundle_id}/credentials/{credential_id}
```

Neither call returns a secret. A caller can see which credentials a Bundle has and can inspect one of them, but these endpoints give no way to read the stored secret back.

The type that describes how a credential authenticates is `BetaClaudeTagBundleCredentialAuth`. It is a union, meaning that a value takes one of several forms, and the API reference lists 11 of them. Three are `BetaClaudeTagBundleCredentialBearerAuth`, `BetaClaudeTagBundleCredentialBasicAuth` and `BetaClaudeTagBundleCredentialAnthropicOIDCAuth`. The reference warns that a response can have a type that is not on its list, so code that reads credentials should not treat the 11 listed types as the complete set.